**Q: In the Claude Code VS Code extension, how do I see everything Claude edited in one place? Also, where did "New Conversation" go?**

Claude Code 2.1.334, released December 1, 2026, covered both. It added a count of changed lines in the chat header and a "Review Session Changes" command, and both open the files Claude edited in a session in one diff tab. The "New Conversation" command was renamed "New Session", part of a change that made the panel say "session" instead of "conversation" or "chat" in menus, dialogs and notices. The release also raised the limit on grouped sessions from 1,000 to 10,000 per project, and added a notice when adding to a group would exceed it.